`audience`, inside the `match` block of an Anthropic federation rule, must equal the `aud` claim of the Microsoft Entra token exactly. With v2.0 tokens that value is the client ID of the app registration representing the Claude API audience: a plain GUID, written `<APP_ID>`, with no prefix.

```json
{ "audience": "<APP_ID>" }
```

The prefixed form `api://<APP_ID>` has a different job. It is the resource an Azure workload names when asking for its token. Decode a real token and copy its `aud` value into the rule.